A site quality coordinator tracks open corrective actions on a dashboard. After one full investigation she expects several entries, finds one, and wants to know whether the page was really updated.

One row is correct. The Quality Register is the Quality command-center page of open corrective actions in Claude for Manufacturing, and the `inspection-to-capa` chain writes no row of its own there. `ncr-writeup` writes the row at step 2, and `root-cause-capa` adds the 8D report's fields at step 6. Both use the key `<site>_<ncr_ref>`, so one chain run leaves one row.

The chain reports the register once, at the end. It calls the register updated only when a publish returned a URL in that run. Otherwise it says "The Quality Register was not updated: [reason]." It never reports the register as shared.